# Worked example: following a proxy token through a rotation

An operator runs a Claude Code self-hosted environment, which is in public beta on Team and Enterprise plans, on Claude Code v2.1.238 or later. A separate process on the host overwrites `/run/proxy/token` with fresh `Proxy-Authorization` values. Because the token is rotated in place, the operator chooses the file flag, and the file's trimmed contents become the header value. Had the token been generated on demand, `--proxy-authorization-command` would fit, using the trimmed stdout of a shell command, for instance `Bearer <token>`.

```text
Runner environment:
  HTTPS_PROXY=http://proxy.example.com:8080
  ALL_PROXY=http://old-proxy.example.com:8080
Runner flag:
  --proxy-authorization-file /run/proxy/token
```

**Startup.** The runner brings up a forward proxy of its own, the listener, on `127.0.0.1`. Registration with the control plane comes afterward, and a listener failure would end the process at this point. `HTTPS_PROXY` is rewritten to the listener's address for the runner, its lifecycle hooks, and all of its sessions.

**A session begins.** Its environment has the rewritten `HTTPS_PROXY`. The leftover `ALL_PROXY` has been removed, along with any spelling of `HTTPS_PROXY` or `HTTP_PROXY` that the operator did not set, and `NO_PROXY` is pinned to the runner's own value. The listener is the session's only way to the corporate proxy.

**First connection.** The listener opens a connection to the proxy, the runner reads the file, and token A goes out as the header.

**Rotation.** The other process writes token B. Nobody restarts the runner. The next connection triggers another read and carries token B, while the earlier connection remains usable under token A until the proxy closes it or the runner exits.

Neither token shows up in the runner's logs, since the runner never logs the header value.